`AnthropicOkHttpClient` provides the static method `fromEnv()`, which returns an `AnthropicClient` for the Claude API. In the Anthropic Java SDK this is the default construction. Credentials are resolved from the environment: `ANTHROPIC_API_KEY`, or `ANTHROPIC_AUTH_TOKEN`, or a profile created with `ant auth login`. It is the preferred choice for local development, where a key should not be hardcoded.

```java
import com.anthropic.client.AnthropicClient;
import com.anthropic.client.okhttp.AnthropicOkHttpClient;

AnthropicClient client = AnthropicOkHttpClient.fromEnv();
```